**An onboarding conversation about who changes the agent (Claude Managed Agents, PHP)**

A developer new to a PHP codebase searched it for `agents->create` and found nothing. She asked a colleague where the agent came from.

"It's defined in files in the repository," he said. "So is the environment. We sync them with `ant apply`, a command in the Anthropic CLI. Version-controlled definitions synced that way are the recommended approach for Managed Agents."

"What's left for the PHP code?"

"Sessions. Creating and updating agents and environments is called the control plane, and the `ant` CLI owns it. Starting sessions with an agent's ID is the data plane, and that part is ours. An agent is persistent. It gets created once, we keep its ID, and every `$client->beta->sessions->create` call passes that ID. If we had created it in PHP, we would store the ID that `$client->beta->agents->create` returns and reuse it in the same way."

She wanted a different system prompt and asked where to put it.

"That depends on how far the change should reach. `model`, `system` and `tools` are all set on the agent object. If you want the agent itself to change, that's an update, so edit its definition and run `ant apply`."

"I only need it for one session."

"In that case leave the agent alone. The session's `agent` parameter has a form called `agent_with_overrides`, which replaces those settings for that single session. Look up its exact PHP shape in the SDK repository or the Managed Agents documentation. Don't guess it from a cURL example or from another language's SDK."